**Two Views of One Workflow: Flowchart and Operational Sequence**

The Unity Lifecycle Workflow document, part of the Video SDK skill in the partner-built Zoom plugin (anthropics/knowledge-work-plugins GitHub repository), describes a Zoom Video SDK Unity integration twice. A flowchart gives eight stages, and a numbered operational sequence gives six steps.

The flowchart's eight stages run as follows: get a token from the backend, initialize the Unity wrapper, bind SDK events, join the session, map state to the Unity scene/UI, handle media and participant updates, leave the session, and dispose of the wrapper and resources.

The two views differ in how they group the setup work. In the flowchart, initializing the wrapper and binding SDK events are separate stages. The operational sequence merges them into step 2, "Initialize SDK wrapper and event handlers." Either way, this work is complete before the app joins the session.

They also describe the in-session period differently. The flowchart speaks of mapping state to the scene/UI and then handling media and participant updates. The operational sequence is more specific about mechanism: step 4 starts and stops local media via the wrapper APIs, and step 5 applies participant and media updates to Unity scene objects. Both of those steps come after the join in step 3.

At the end, the flowchart's separate leave and dispose stages correspond to a single step 6 in the sequence. The order of token, setup, join, in-session work and cleanup is the same in both views.